A QA lead copies a code-review subagent and an agent team setup from a previous job. Both name a model that her new company doesn't permit, and she expects them to crash. They run, and she sees a warning for the subagent but nothing for the teammates.

When Claude Code's `availableModels` allowlist blocks a subagent or teammate model override, Claude Code uses a fallback model rather than failing the request. In interactive sessions it warns when it substitutes a top-level subagent's model. It doesn't report a teammate's fallback.

Family aliases such as `opus` are a special case. On the Anthropic API and Claude Platform on AWS, a blocked alias moves to the newest version of its family that the list permits, if there is one. Before v2.1.222, an alias fell back like any other blocked value on every provider.